Hana leads an engineering group whose hardest problem has resisted every attempt. She has already run it through Claude Opus 5, the results still fall short of what she needs, and she wonders whether Anthropic has anything stronger.

Claude Fable is the tier for that case. It is Anthropic's most capable model yet, a new tier that sits above Claude Opus and is built for the toughest challenges. The current Fable model is Claude Fable 5.1, which she selects on the Claude API by setting the `model` parameter to `claude-fable-5-1`.

The warning is price: Fable comes at a higher cost than Opus. Hana should reserve Claude Fable 5.1 for work where the extra capability is worth paying for, such as this problem, and keep her team's routine requests on lower tiers like Claude Sonnet 5 or Claude Haiku 4.5.